**Our Claude apps gateway returns a `400` beginning with something like `tools.0.model:`. Is that a config problem for me as operator, or a bad request from the developer?**

The prefix is the path of a request field whose model or value the gateway refused. The rest of the message tells you who acts:

- `is not in your role's availableModels allowlist`: edit `availableModels` in the `managed` policy that sets this developer's list.
- `is blocked by your role's deniedModels denylist`: edit `deniedModels` in every policy that applies to the developer.
- `is not in the operator's model allowlist`: edit `models` in the gateway configuration.
- `refused by this gateway:`: the developer needs to correct the request field at that path.

The first three edits are what you make if you want to allow the model.